An invoicing software company sells to customers who each insist on their own cloud: some buy through AWS, some through Google Cloud, and a few through Microsoft. The lead developer wants a feature that drafts payment reminders with Claude, and worries that the basic way of prompting the model might be experimental on some of those clouds.

The Messages API, which gives direct prompting access to Claude models, has stable status on all of these platforms:

- Claude API
- Amazon Bedrock
- Amazon Bedrock (bedrock-runtime)
- Claude Platform on AWS
- Claude Models on Google Cloud (Anthropic managed)
- Claude Models on Google Cloud (Google managed)
- Microsoft Foundry

The developer can therefore base the reminder feature on the Messages API for the AWS, Google Cloud and Microsoft customers alike. On Google Cloud, both the Anthropic managed and the Google managed offerings are covered.